Automatic context management, which has Claude summarize earlier messages when a chat approaches the context window limit, comes with a usage cost. Longer conversations that trigger it consume more of the usage limit, the allowance for how much a person can interact with Claude over a period of time. Anyone approaching their usage limit in a longer chat should try starting a new conversation. The feature runs only when code execution is enabled.